A print shop's proofing tool sends several hundred restaurant menus to an agent on Claude Managed Agents (beta), which checks them in a dynamic workflow run: work that the agent splits into phases and threads using a workflow it writes itself. The developer assumes that her status page must show that workflow before it can say how the job went.

It doesn't. Following a run, reporting its result and reporting its cost all work without reading the workflow. Start and end events are enough to track a run, as in this Python loop:

```python
open_runs: set[str] = set()
with client.beta.sessions.events.stream(session.id) as stream:
    for event in stream:
        if event.type == "workflow_run.created":
            open_runs.add(event.workflow_run_id)
        elif event.type == "workflow_run.status_ended":
            open_runs.discard(event.workflow_run_id)
            print(f"Run {event.workflow_run_id} ended: {event.result.type}")
```

Reading the workflow costs a paid turn in the session. That turn belongs to other occasions, such as improving the quality, cost or speed of a run that has already happened.